Commuters greet a ferry-timetable assistant on Claude Sonnet 5, whose instructions open with the rider's name, today's date and "mode: weekend schedule". The lengthy route rules below that header are rarely read from cache.

Claude API prompt caching depends on an identical prefix, and the system prompt sits near the front. A varying value there invalidates everything that follows. The system prompt should be frozen, with changing details injected later in `messages`. Claude Sonnet 5 lacks mid-conversation system messages, so they go in as user text:

```json
"system": [{"type": "text", "text": "<route rules>", "cache_control": {"type": "ephemeral"}}],
"messages": [
  {"role": "user", "content": "Rider: Ines. Date: Saturday. Mode: weekend schedule. When is the last boat?"}
]
```

Where the model and platform support it, for example on Claude Sonnet 5.5, a `{"role": "system", ...}` message after the user turn can carry them instead. It cannot be `messages[0]`.